# Editing versus redacting agent memory in the Claude Compliance API activity feed

The Claude Compliance API lists an organization's recorded activities at `GET /v1/compliance/activities`. Two of its activity types describe changes to agent memory documents, which belong to memory stores and have a history of versions. The two look alike but record different operations.

An edit appears as `platform_memory_updated`. This type means that a memory document's content or its path was updated. The record always names the document in `memory_id` and the containing store in `memory_store_id`. It may also carry `memory_version_id` and `workspace_id`, but both are optional and can be null.

A redaction appears as `platform_memory_version_redacted`. The target here is one historical version of the document. Redaction scrubs the stored content of that specific version, while the version itself continues to exist in the history.

The required fields differ between the two types:

| Field | `platform_memory_updated` | `platform_memory_version_redacted` |
|---|---|---|
| `memory_id` | required | required |
| `memory_store_id` | required | required |
| `memory_version_id` | optional, nullable | required |
| `workspace_id` | optional, nullable | optional, nullable |

A redaction record therefore always identifies its target with three IDs. Its `memory_id` is the tagged ID of the memory that the version belongs to, in the form `"mem_01HX..."`, and its `memory_version_id` is a tagged version ID in the form `"memver_01HX..."`. The ID fields of such a record look like this:

```json
{
  "type": "platform_memory_version_redacted",
  "memory_id": "mem_01HX...",
  "memory_store_id": "memstore_01HX...",
  "memory_version_id": "memver_01HX..."
}
```

Both types also include a required `actor` field, omitted above, along with the optional `id`, `created_at`, `organization_id` and `organization_uuid` fields.